**Going through the Raindrop integration before we add it to Claude. Which of its tools have to do with agents?**

Three tools in Raindrop's MCP server carry "agent" in their names: `ask_agent_question`, `get_agent_conversation` and `get_agent_progress`. Each appears in the tool list on Raindrop's Claude marketplace listing, whose tagline is "Monitor your Agent". They are part of a larger set of tools that a coding assistant can call through the server, which also has tools for evals, datasets, signals, dashboards, annotations and memory, such as `create_eval`, `create_signal` and `create_memory`.